`getSharePipe()` is the method of `IZoomVideoSDKShareAction` that returns the `IZoomVideoSDKRawDataPipe*` for a screen share in the Zoom Video SDK for Windows. A share action represents one specific share stream, and the one to use is the pointer passed to the `onUserShareStatusChanged` callback. In the Zoom plugin's example, a null pipe ends the function before any subscription is attempted.

```cpp
IZoomVideoSDKRawDataPipe* sharePipe = pShareAction->getSharePipe();
if (!sharePipe) {
    return;
}
```